A public library's reading-recommendation tool was built on a grant that ends in June 2027, and no money is set aside for changes before then. The tool calls `claude-sonnet-5-5`, so the systems librarian needs to know whether it will keep working that long.

It fits within the commitment on Claude Platform. Claude Sonnet 5.5 was released on September 28, 2026, and its retirement will come no sooner than September 28, 2027, a year after release and three months past the grant's end. The model is still available, though it is now a legacy model, and Claude Sonnet 5.6 is the current Sonnet. Developers on Claude Sonnet 5.5 should consider migrating to Claude Sonnet 5.6, so the librarian can list that move in the next funding request and consult the Claude Sonnet 5.6 migration guide to see what changes.